An operations engineer inherits an older Model Context Protocol (MCP) server whose prompts list values in one array and their labels in a parallel array. He needs to know whether that shape survived the enum redesign.

MCP proposal SEP-1330 (created 2025-08-11) kept it as `LegacyEnumSchema`. In the proposed meta-schema, it requires `enum` (an array of strings) and `type` (constant `"string"`), and it optionally allows `title`, `description` and `enumNames`, an array of strings giving display names.

```json
{
  "type": "string",
  "title": "Color Selection",
  "enum": ["#FF0000", "#00FF00", "#0000FF"],
  "enumNames": ["Red", "Green", "Blue"]
}
```

Unlike the four new titled and untitled definitions, `LegacyEnumSchema` does not set `additionalProperties: false`. The proposal called `enumNames` non-standard and said existing implementations would work until a protocol-wide deprecation strategy is implemented and the schema is removed. SEP-1330 is a Final, historical record, so he checks present status in the current MCP specification.